A balance sheet that fails to balance can be made visible by turning its check value red. Two methods achieve this: an Excel conditional formatting rule, "Cell Value ≠ 0" → red font, or the custom number format below.

```
[Red][<>0]0.00;[Red][<>0](0.00);0.00
```

With either one, a zero result (balanced) stays black or in standard formatting. The row carrying this format goes under Total Liabilities and Equity and is called the Balance Sheet check row in the 3-statement-model skill of Anthropic's anthropics/financial-services repository.